**Does the employment-legal investigation skill only count the documents it flags, or everything it looked at?**

It counts both. In the employment-legal plugin of Anthropic's claude-for-legal repository, the internal-investigation skill has Claude create a `documents-reviewed.yaml` file for each matter, with one counter for documents reviewed and another for documents surfaced, meaning those that met the skill's pull criteria:

```yaml
# [WORK-PRODUCT HEADER — per plugin config ## Outputs — differs by role; see `## Who's using this`]
matter: "[matter name]"
total_reviewed: 0
total_surfaced: 0
last_updated: "[ISO date]"
documents: []
```

Both `total_reviewed` and `total_surfaced` start at 0, and the `documents` list is empty when the matter opens. The file carries the work-product header at the top and a last-updated date in ISO form.